**`skills` on the agent definition**

`skills` is an array on a Claude Managed Agents (beta) agent that attaches skills, which are reusable, filesystem-based resources of domain expertise. In the Python SDK:

```python
agent = client.beta.agents.create(
    name="Financial Agent",
    model="claude-opus-5-6",
    system="You are a financial analysis agent.",
    skills=[
        {"type": "anthropic", "skill_id": "xlsx"},
    ]
)
```

This array is one of two ways that skills reach an agent. In the other, they are loaded from a GitHub repository mounted on the session.